Switching levers is a legitimate use of a round when hill-climbing a Claude-powered app, which means repeatedly changing the app and re-scoring it on a fixed eval. In place of one more rewording of the same prompt sentence, the round alters a different kind of thing, for example a tool description or an API parameter. The purpose is exploratory: it shows where the headroom, the room for improvement, actually is. This holds especially in the early rounds of the loop.